**Google access token for Update Workspace (Google Cloud, Anthropic managed)**

`gcloud auth application-default print-access-token` supplies the credential in the Update Workspace example for Google Cloud (Anthropic managed). The shell substitutes the command's output, a Google application-default access token, into a bearer header:

```bash
-H "Authorization: Bearer $(gcloud auth application-default print-access-token)"
```

The header has the same `Authorization: Bearer` form as the example for the Claude API at `api.anthropic.com`, but there the value is `$ANTHROPIC_API_KEY`, while here it is the token from `gcloud`.